Beyond claude.ai chats, files, and projects, the `read:compliance_user_data` scope opens up session data in Anthropic's Compliance API. A session here is one that an organization's user runs in a Claude app or agent, with Cowork and Claude Code as examples. The scope permits two operations on them: listing the sessions and retrieving their transcripts. It has to sit on a Compliance Access Key, which primary owners and organization owners create in claude.ai. Console Admin API keys have no selectable scopes and can't carry it.